**Q: Won't dropping effort on Claude Fable 5 put us behind the older model we used to run maxed out at `xhigh`?**

Often it's the reverse. Effort controls the balance of intelligence, latency and cost, and Claude Fable 5 at lower effort settings still performs well, frequently exceeding what prior models achieved at `xhigh`. That is "often," not "always," but a lower setting doesn't automatically mean a step backward. Two situations call for turning effort down on Claude Fable 5. One is a task that completes but takes longer than necessary. The other is when you want a quicker, more interactive working style, such as short back-and-forth exchanges with a developer.